The unified HIPAA configuration turns off these settings when a Claude Enterprise organization moves to it from chat only:

- Code execution and file creation (Capabilities > Code execution)
- Cowork (local mode)
- The Code tab in Claude Desktop (Claude Code > Desktop)
- Dynamic workflows
- Skills, skill creation, and skill sharing (Plugins & skills > Policy)
- Plugins that the organization distributes
- Claude in Chrome
- "Automatically approve" mode and "Always allow" for connector tools that make changes (Capabilities > Tool approvals)

An Owner can re-enable them in Organization settings. Doing so does not change whether the Business Associate Agreement (BAA) covers them.